A consultant newly embedded with an airline crew-rostering vendor is asked to run agents on the company's own Kubernetes cluster. Coworkers can see the setup material for it, while his browser shows only a notice about access.

What the vendor uses is self-hosted Claude Managed Agents, and access to it is by request. An organization that doesn't have it yet contacts its Anthropic account team.

The consultant's case is the other one. If he belongs to a Claude Console organization that already has access, no new request is needed. He signs in to the Claude Console at https://platform.claude.com, switches to that organization, and reloads the page that he was viewing. The organization that matters is the one that holds the access, so a person who belongs to several has to select that one after signing in.